Writing and editing `*.Designer.cs` files for DevExpress reports, along with the `InitializeComponent` structure, bands and controls, is the subject of one skill in the Dx Reporting plugin for Claude. It is aimed at XtraReport layout code that is created or modified in Visual Studio or in JetBrains Rider, and both IDEs appear in its name: `devexpress-visual-studio-rider-report-design`.